"No checks defined for this file type" is the answer for an edited file whose path doesn't end in `.py`, such as a README. A `.py` file is opened in `"rb"` mode and handed to `ast.parse`, and a clean parse produces "Syntax check passed". Three exception types, `OSError`, `SyntaxError` and `ValueError`, are caught and turned into a failure string.

```python
try:
    if file_path.endswith(".py"):
        with open(file_path, "rb") as f:
            ast.parse(f.read(), file_path)
        return "Syntax check passed"
    return "No checks defined for this file type"
except (OSError, SyntaxError, ValueError) as e:
    return f"Verification failed: {e}"
```

This logic is the body of `verify_changes(file_path)`, a sample Python helper for the Claude API's text editor tool, `str_replace_based_edit_tool`.